The Claude Agent SDK was being adopted by Hebbia, an AI platform for institutional finance, as of July 2026. Hebbia's aim was to compose its analysis jobs as smaller, repeatable, checked steps rather than as a single model run. The company's position was that decomposing work into steps still matters "no matter how brilliant the model is," because firms want control over which documents feed the analysis and how each step is built.